**I connected with `/web-setup` and a repository is missing. What should I check?**

*Used the terminal route for Claude Code cloud sessions, not the browser. One repo won't show.*

With `/web-setup`, cloud sessions reach every repository that your GitHub CLI (`gh`) token can access, so start by testing that login. In your shell, run:

```bash
gh repo view OWNER/REPO
```

Replace `OWNER/REPO` with the repository in question. The command tells you whether your GitHub CLI login can see it.

Also consider whether you've changed accounts. If you switched `gh` accounts after connecting, run `/web-setup` again inside the Claude Code CLI so your cloud sessions get the token for the account you use now.